A pull request at a solar-panel installer trims the Helm values for its quote-building agent. The author removed the line holding a version number, arguing that a trial install on Kubernetes succeeded without it.

The reviewer should ask for the line back. The `cma-server` chart for self-hosted Claude Managed Agents does install when `release` is missing, which explains the clean trial. The trouble arrives later: the chart refuses every `helm upgrade`, including one that changes only a setting.

The line belongs at the top level of `cma-server-values.yaml`, and its value is the version used as the image tag, found in the release archive's name after the `v`. For images tagged `1.2.3`:

```yaml
release: 1.2.3
```

The same line is copied into `cma-values.yaml` for the sandboxes chart, which also refuses `helm upgrade` without it.